Deleting an external key and adding the customer's key a second time is an available repair in Enterprise Frontier Safeguards (EFS) on Claude Platform under two conditions. No workspace may be using the key, and the key's user profile ID must be absent or incorrect. That ID is `user_profile_id`, written `UserProfileID` in C# and Go, `userProfileId` in Java, and `userProfileID` in PHP. The error that this repair addresses can arise when a platform attaches a customer's key, and it is called `key_profile_mismatch`.